**How to outline a site's quality management SOPs**

The clinical-trial-protocol skill in Anthropic's healthcare GitHub repository includes an NIH/FDA protocol template for Phase 2 and 3 trials. Its Section 10.1.8 says that each site, clinical and laboratory alike, should have Standard Operating Procedures (SOPs) for quality management. In the template's terms, quality management is the system for assessing the quality of processes within a system, and quality assurance (QA) and quality control (QC) both fall under it. The five steps below follow the template's list of what the SOPs describe.

1. **Describe the evaluation.** Explain how data and, when applicable, biological specimens will be evaluated for compliance with the protocol, ethical standards, regulatory compliance, and accuracy in relation to source documents.
2. **List the documents to review.** The template's examples are case report forms (CRFs), clinic notes, product accountability records, specimen tracking logs, questionnaires, and audio or video recordings. State who is responsible for the reviews and how often they take place.
3. **Assign responsibility for issues.** Name who will address QA issues and who will address QC issues. Correcting a procedure that does not comply with the protocol is the template's example of the first kind, and correcting a data entry error is its example of the second.
4. **Cover staff training.** Set out the training methods and the way training will be tracked.
5. **Add calibration exercises, if applicable.** These are conducted both before and during the study. They train examiners and maintain acceptable intra- and inter-examiner agreement.

The protocol itself needs only a brief description of the quality management plans in Section 10.1.8.